One role that saves conversation records, deletes them and runs tests looks far too broad to the AWS administrator at a chain of bike shops. The shops use a repair-advice chatbot built on Claude Platform, and its developer wants to show how the access is divided.

The transcripts role in the Enterprise Frontier Safeguards (EFS) Terraform setup file for Amazon S3 ties each S3 permission to a source identity (`aws:SourceIdentity`), the purpose name a caller sets on assuming the role:

- `anthropic-efs-transcripts` writes under `transcripts/*`.
- `anthropic-efs-transcripts-removal` lists versions under `transcripts/*` and permanently deletes them.
- `anthropic-efs-transcripts-check` writes, lists and removes a probe, only under `transcripts/test-setup/*`.

A session carrying the writing identity therefore gets none of the removal statements. Reading is missing for all three: the policy has no statement allowing `s3:GetObject`. The published file shows this for review; the customer runs only the **Connect storage** dialog box's file.